`not_checked`, `unreadable`, and `not_applicable` are the three `type` values in `purview_sensitivity_labels` that explain why the Compliance API reports no Microsoft Purview sensitivity labels for an upload (beta, Claude Enterprise). With `not_checked`, Anthropic didn't read the labels, as happens with files over 30 MiB, or the read didn't finish. With `unreadable`, a label couldn't be read, for example from a damaged, password-protected, or older-format Office file. With `not_applicable`, the file is of a kind that Anthropic doesn't read labels from, such as an image.